A fitness app team is trimming its self-hosted Claude Managed Agents server and plans to remove the automated session review. Its workout-plan agent is currently halted after being flagged. The operations engineer intends to change the server configuration first and deal with the agent later.

That order would cause trouble. The review feature is risk detection, and its **Auto-pause** setting paused the agent. Once risk detection is off on the server, the console can't resume paused agents. The engineer should work in this sequence:

1. Have an administrator open the workout-plan agent's page and click **Resume**, and repeat for every paused agent that should run again.
2. Set `serve: false` under `risk_detection` in the settings file.
3. Apply the change.

On Docker Compose, any `CMA_RISK_DETECTION__SERVE` line in `.env` must also be deleted, followed by the Docker Compose restart step.